Gareth oversees support for a holding company that owns four online stores under different names. His agents juggle separate inboxes, a social media coordinator answers comments and private messages on her own, and quality reviewers read only a small sample of chats. He would like one place for all of it.

Richpanel, whose Claude marketplace listing is called Richpanel AI, reports that its customers use the helpdesk for each of these needs. According to Richpanel, customers run multi-brand and multi-store support from one inbox. They also manage social media comments and DMs (direct messages) through it. And they use it for QA, or quality assurance, on 100% of conversations, rather than on a sample. Gareth lists those three uses, as Richpanel states them, against his three problems when he presents options to the company's owners.